Teams whose data sits in Snowflake, Databricks, ClickHouse, BigQuery, or Amazon Redshift can have Claude build dashboards from it through Claude Dashboards, which entered beta on October 8, 2026. Those five are examples Anthropic gave of the kind of data platform the feature connects to. A user's other connectors, such as Salesforce, work with it as well.